Every replayed diagnosis that comes back wrong (❌) or harmful (🚫) in Anthropic's oncall-kit must be paired with the playbook change that would have prevented it, written as a proposed diff. Those diffs sit together with the grade table and per-incident links in a single results file. Claude writes that file, `eval/replay-results.md`, as the last step of Phase 3 (Validate) in the `oncall-setup` skill, the phase that tests draft triage playbooks on held-out incidents.